# Code review: a pull request that switches a service to Claude Opus 5.6

**Summary from the author:** This change moves our Claude API service from Claude Opus 5.5 to Claude Opus 5.6. It rewrites the system prompt from scratch and applies the new version to every conversation, including open ones.

**Comment 1: check the code changes against the migration guide.** The description doesn't say how you decided what to edit. Anthropic's Claude Opus 5.6 migration guide, at platform.claude.com/docs/en/models/opus-5-6/migration-guide, covers what to change in code. Please go through it and note which items apply to this service.

**Comment 2: confirm the ID, limits, and prices.** Don't copy these values from our old Claude Opus 5.5 config. The Claude Opus 5.6 overview page, at platform.claude.com/docs/en/models/opus-5-6/overview, lists the model IDs, limits, and prices. Verify each value there before merging.

**Comment 3: restore the system prompt.** Anthropic's prompting advice for Claude Opus 5.6 is to keep the prompts you run on Claude Opus 5.5 and change them only where you see one of the documented behaviors. One targeted edit may apply here. The service asks for number-only answers, and at `low` or `medium` effort Claude Opus 5.6 occasionally skips steps and miscalculates on those. If we run at either effort level and rely on those answers, add this to the system prompt:

```text
Before you give a number, work the calculation out step by step, in your thinking or with a tool, even when the user asks for the number only.
```

**Comment 4: leave open conversations alone.** Editing the system prompt mid-conversation can fail the prefix check and return a 400 error. Change it for new conversations only. For a conversation that has already started, send the instructions in a new message.

**Status:** changes requested.